A data analyst wants to type in a few variables for work on his own laptop in Claude Desktop's Code tab. He clicks a gear icon in the environment selector and lands in the form for one of his saved environments, which isn't what a teammate showed him.

The teammate used the local environment editor, which opens from the gear icon on the entry for your own computer, not from the gear on a saved environment. Where to hover depends on the layout:

* If the selector is under the prompt box, hover over your computer's entry, the first one under **Local**, and click the gear icon if it appears.
* If the selector is above the prompt box, hover over **Local** and click the gear icon.

When the selector is under the prompt box and no gear appears, the editor isn't available, and he has to set his variables another way.